**Permission modes in Claude Code cloud sessions**

*I use Bypass permissions in my terminal. Where's that setting at claude.ai/code?*

It isn't there: cloud sessions offer neither Bypass permissions nor Manual. A permission mode sets how much Claude does without asking you, and a Claude Code cloud session has three:

* **Auto**: a classifier reviews Claude's actions instead of asking you. It appears unless your organization turns off auto mode.
* **Accept edits**: Claude can run most shell commands and make most file edits without asking you.
* **Plan**: Claude proposes an approach and waits for your approval before editing files.

At claude.ai/code, open the **+** menu in the input box, select **Permission mode**, and choose one. Plan suits a task where you want to see the approach first.